Tomás leads support engineering at a travel company, and a teammate tells him that one line of work inside an agent session has been put away while the session as a whole carries on. He wants a record of which one it was.

He can get it from the Claude Compliance API. Its activity feed, served by `GET /v1/compliance/activities`, logs `platform_agent_session_thread_archived` whenever a thread within an agent session is archived:

```
GET /v1/compliance/activities?activity_types[]=platform_agent_session_thread_archived
```

The activity identifies the archived thread in `thread_id` (for example "thread_01HX...") and the session that the thread belongs to in `session_id` (for example "session_01HX..."). Tomás should not look under `platform_agent_session_archived`, because that separate type records a whole agent session being archived and carries `session_id` with no thread identifier.